Storage on a podcast-editing service's database keeps climbing, although a nightly job clears out finished agent sessions. The service runs self-hosted Claude Managed Agents with risk detection on, and part of what remains turns out to be the safety reviews.

Risk detection stores its reviews in your own database without an expiry, and deleting a session leaves its reviews in place. `risk_detection.retention_age` has no default value, so nothing gets deleted until you set it. Once set, it removes reviews and past checks older than that age:

```yaml
risk_detection:
  retention_age: 672h
```

Put this in the server's settings file and apply the change. Decide carefully first. Deletion begins roughly a minute after the change is applied, it cannot be reversed, and turning risk detection off does not halt it.